**What does "Runs in each session" mean next to a connector on my Claude plugin's page? It doesn't seem to do anything in chat.**

That label marks a bundled local connector. Instead of reaching a service over the internet, a local connector runs a program on a machine, which could be your computer or one in the cloud. On some plugin pages you won't see the label; the local connector is listed apart from the plugin's other connectors instead.

What you're seeing in chat is expected, because local connectors don't work there. They work in Claude Code and in a Cowork session running on your computer in the Claude desktop app, so move the task to one of those.